`ant beta:agents list` lists Claude Managed Agents agents, and a `--transform` expression narrows its output to the ID of an agent with a given name. On a self-hosted server, this `ant` CLI call finds the agent called `Quickstart agent` and saves its ID in a shell variable:

```bash
AGENT_ID=$(ant beta:agents list --format raw \
  --transform 'data.#(name=="Quickstart agent").id' --raw-output)
```

`AGENT_ID` can then be passed to `--agent` in `ant beta:sessions create`.